A prompt evaluation workflow, as taught in Claude Academy's Building with the Claude API course, is a repeatable process for measuring how well a prompt works with Claude. A typical version has five steps. First, draft a prompt. Second, create an eval dataset of sample inputs. Third, feed that dataset through Claude to collect responses. Fourth, feed the responses through a grader that scores them. Fifth, change the prompt and repeat the whole process to see whether the score improves.